**Upgrading from Claude Haiku 4.5 breaks a request that starts Claude's reply**

An application on Claude Haiku 4.5 may write the opening words of Claude's reply itself, as a final `assistant` message. Haiku 4.5 accepts this, at the cost of thinking, which the Claude API turns off for that request. After a move to Claude Sonnet 4.6 the same request is rejected, as it is on every Claude 4.6 or later model and on Claude Mythos Preview. The technique involved is called prefill.